**Briefing: what a team needs before a TRES–DeBank check**

*What it is.* `tres-asset-balance-validation` is a skill in the TRES Finance plugin, the official TRES Finance plugin for Claude Code. The plugin, which appears in the anthropics/claude-plugins-community repository on GitHub, handles blockchain accounting workflows, ledger management and transaction analysis.

*What to have ready.* The skill names three prerequisites. Access to TRES Finance must be authenticated via `get_viewer`, which is also the first call made, to confirm the organization name. A DeBank API key is needed, and the skill states that a free one is available at cloud.debank.com. Finally, TRES must be tracking at least one EVM wallet with a `0x...` address.

*Which chains are covered.* The skill supports sixteen EVM platforms: Ethereum, Arbitrum, Optimism, Polygon, Base, Avalanche, Binance, Gnosis Chain, zkSync, Fantom, Celo, Berachain, Linea, Scroll, Sonic and HyperEVM.

*How DeFi holdings are located.* DeBank is consulted first. The skill fetches DeBank's `all_complex_protocol_list` for each wallet to learn which protocols have positions, and it then maps the DeBank protocol names to TRES application names, which are written in lowercase with hyphens.

*What gets flagged.* For every EVM wallet, token amounts are compared per asset, with the tokens underlying DeFi positions included. The skill marks matches, minor differences and major discrepancies, and it also flags missing assets, untracked tokens and unmatched positions.